Two prompting techniques shape a sprint retro drafted by Claude Cowork: asking for reasons and setting a length limit. Asking for the reason behind each item, as in "slipped with reasons," forces synthesis, since a retro is about why things happened and not about the list itself. A length limit, such as keeping each section to what is discussable in a 30-minute meeting, prevents an exhaustive list and brings forward what is worth talking about.